A consultant builds agents for two clients, each with its own organization. He likes the collection of notes that one client's agent works from and plans to reuse it for the second client by pasting in its identifier.

That collection is a memory store in Claude Managed Agents (beta API), one of the resources that can be attached to a session through the `resources` parameter of Create Session (`POST /v1/sessions`). In the session object, the attached store has `type: "memory_store"` and is identified by `memory_store_id`:

```json
{ "type": "memory_store", "memory_store_id": "memstore_abc123" }
```

The ID has the form `memstore_...` and matches the pattern `^memstore_[a-zA-Z0-9_]+$`. His shortcut does not meet the ownership rule: the store must belong to the caller's organization and workspace. For the second client he needs a store that belongs to the organization and workspace making the call.